**Reading my first Claude API bill since enabling prompt caching. How many different input prices am I looking at?**

Prompt caching splits input into three billed categories. Cache writes are tokens being stored in the cache, and their price depends on the entry's TTL (its lifetime): a 5-minute write costs 25 percent more than base input tokens, and a 1-hour write costs 2x base input tokens. Cache reads, also called hits, are tokens served from the cache, and they cost a fraction of the base input token price. That read multiplier differs by model, so look up the one for the Claude model you call instead of assuming a single figure. Everything left uncached is billed as regular input tokens.